**Teardown question: how do I shut down the real browser without pulling it out from under an action Claude is still running?**

Order the steps in your `close()` override. For a driver that subclasses `BetaAbstractBrowserToolset20260801` (the beta browser toolset in the Anthropic Python and TypeScript SDKs), call the parent's `close()` first, so no call is still using the browser. After that, close your backend, the wrapper around your automation library, provided it isn't closed already. In TypeScript, await the parent call.

```python
def close(self) -> None:
    super().close()
    if not self.backend.closed:
        self.backend.close()
```

```typescript
override async close(): Promise<void> {
  await super.close();
  if (!this.backend.closed) {
    await this.backend.close();
  }
}
```